**The `context_management` parameter**

`context_management` controls how Claude manages context across multiple requests in the beta Messages API, for example whether function results are cleared. Its optional `edits` array lists the edits to apply, and each entry has one of three types: `clear_tool_uses_20250919`, `clear_thinking_20251015` or `compact_20260112`. It cannot be combined with the `compaction` parameter.

```json
{
  "context_management": {
    "edits": [{"type": "clear_tool_uses_20250919"}]
  }
}
```